`deletion_protection` is an optional boolean on `anthropic_federation_issuer` in the Anthropic Terraform provider, and it defaults to `true`. While it is on, Terraform refuses to destroy or replace the federation issuer, an action that archives the issuer. Destroying or replacing it takes two steps in order: set the argument to `false` and apply that change, then carry out the destroy or replacement.

```terraform
resource "anthropic_federation_issuer" "example_federation_issuer" {
  issuer_url          = "https://token.actions.githubusercontent.com"
  name                = "github-actions"
  deletion_protection = false
}
```